**What remains when `$(cmd)` prints nothing**

If `cmd` produces no output, `rm -rf ~/$(cmd)` is left pointing at your home directory. Claude Code reasons from that empty case: for an `rm` target that ends in a command substitution, it checks whatever path would remain without the substitution's output. When that remainder is a critical path, one of the directories Claude Code guards from `rm` and `rmdir`, the command is treated as a critical-path removal.